**Q: I'm new to this and use Claude Code inside WSL on my Windows laptop. Is there anything special I need before I can speak my prompts?**

You need WSLg. Claude Code voice dictation, enabled with `/voice`, works under WSL only when WSLg is present. If you installed WSL2 from the Microsoft Store on Windows 10 or Windows 11, WSLg came with it.

Some setups lack WSLg, and WSL1 is one example. In that case, run Claude Code in native Windows to use dictation. The general requirements hold in either setup: a Claude.ai account and a local microphone.